Deciding how long an MCP tunnel token stays valid in Claude Enterprise happens in claude.ai, where the token is also created. The choices are 90, 180, or 365 days for a connect token and 1 or 7 days for a setup token. A token made for one tunnel works for that tunnel alone, so a second tunnel needs tokens of its own. Both the creation and the lifetime choice belong to an Owner or Primary Owner.